Claude Cowork, a workspace in Claude, can carry a market sizing analysis from start to finish. It does the research, performs the analysis and produces formatted deliverables within one task. The starting point is flexible: a user can hand Cowork existing research or company data to build on, or provide nothing beyond the market question and let Claude work from scratch.